**`ant apply` commands for each CI trigger**

`ant apply` (Anthropic CLI 2.18.0 or later) takes one of two forms in the CI of a user's own repository of Claude Managed Agents files:

```sh
ant apply --dry-run agents environments   # on pull requests
ant apply --yes agents environments       # only on push to the default branch
```

The dry run prints the plan and changes nothing. The `--yes` form applies it, with the merge serving as approval. After applying, the job commits `claude-lock.json`, which holds the resource IDs that later runs depend on.